**Working with Linear issues, statuses and labels from Claude**

Creating and updating issues in Linear is matched by the tools `create_issue` and `update_issue`, while getting and listing issues is matched by `get_issue`, `list_issues` and `list_my_issues`. For issue statuses there are two names to know, `get_issue_status` and `list_issue_statuses`, and for labels there is one, `list_issue_labels`. All eight come from the Linear connector for Claude, which is published in the Claude marketplace on claude.com.